**From three-key dicts to ordinary functions as Claude tools**

A manual Claude API loop describes each tool as a dict of `name`, `description` and `input_schema`, and the code that performs the work sits somewhere else. With the beta tool runner in the Anthropic Python SDK, an ordinary function plays the role of the tool: its signature supplies the input schema, and the function object itself is listed in `tools`. The piece that performs this conversion is the `@beta_tool` decorator, obtained with `from anthropic import beta_tool`.

```python
final_message = client.beta.messages.tool_runner(
    model="claude-opus-5-6",
    max_tokens=1024,
    tools=[create_calendar_event, list_calendar_events],  # @beta_tool functions
    messages=[{"role": "user", "content": "Am I free on March 30, 2026?"}],
).until_done()
```